**Q: I have uncommitted edits, and my terminal is logged in to my personal claude.ai account while the cloud session was started on my work account. Can I still teleport?**

Both points need attention first. Teleporting, which pulls a Claude Code cloud session into your terminal with `claude --teleport`, requires a clean git state. Either commit your changes beforehand or stash them when Teleport prompts you.

The account mismatch blocks you until you fix it: the CLI must be authenticated to the same claude.ai account that was used in the cloud session. Sign in with your work account, then teleport from a checkout of the session's repository:

```bash
claude auth login
claude --teleport
```